**Our proxy routes traffic by tenant using an HTTP header. Can Claude Desktop add that header for us? And some of our people work for several clients, so could the value change per conversation?**

Both are possible in Claude Desktop on third-party (3P), with two different settings. For headers that go on every inference request, such as tenant routing or org IDs, set `inferenceCustomHeaders`. The key isn't limited to the LLM gateway provider and applies to all providers.

When the value has to differ by chat, task or Code session, such as a client's code, give a tag a `header` instead. In your case, the tenant header belongs in `inferenceCustomHeaders` and the client code belongs on a tag.